**Code `-32601`, `Method not found`, from `app.downloadFile`**

Error code `-32601` with the message `Method not found` means that Claude doesn't offer downloads where the view appears. A view is one rendered instance of an MCP App's UI in Claude, and an MCP App is an MCP server's interactive UI. The fix is to read `app.getHostCapabilities()?.downloadFile` before sending the request with `app.downloadFile`, which requires `@modelcontextprotocol/ext-apps` 1.1.2 or later. In TypeScript:

```ts
import { App } from "@modelcontextprotocol/ext-apps";

const app = new App({ name: "Shopping list", version: "1.0.0" });
await app.connect();

if (!app.getHostCapabilities()?.downloadFile) {
  document.querySelector("#export")?.remove();
}
```